False connection under §2(a), meaning a false suggestion of a link with a person, institution or national symbol, is the bar Claude is directed to apply when a proposed trademark falls in scandalous or immoral territory. Flags under the struck-down bars are left out. The stated reason is that USPTO refusals on those bases ended after *Iancu v. Brunetti* (2019) and *Matal v. Tam* (2017), leaving false connection as the statutory bar that survives in that zone. That reading belongs to the `/clearance` skill of Anthropic's ip-legal plugin (claude-for-legal repository).